A mushroom farm's supply agent prints its transcript in two columns: reasoning on the left, action on the right. The Python code collects the two into separate lists and pairs them by position. Occasionally the rows slip, and reasoning about substrate sits beside a lookup for jars.

The pairing assumes one thinking block per response, and adaptive thinking on the Claude API makes no such promise. In a tool loop with `thinking={"type": "adaptive", "display": "summarized"}`, `claude-opus-5-6` can skip the block when its next step is obvious. If a response does have a thinking block, it comes first.

Building each row from a single response keeps the columns aligned:

```python
reasoning, lookups = "", []
for block in response.content:
    if block.type == "thinking":
        reasoning = block.thinking
    elif block.type == "tool_use":
        lookups.append(block.input["id"])
```

A blank left cell then marks a step taken without a thinking block.